**529 on a retry that carries a credit token: do I write my own retry loop?**

*I use the SDK with Claude's fallback credit beta (`fallback-credit-2026-07-01`) and saw this in the logs:*

```text
fallback_credit_token: redemption temporarily unavailable
```

The SDK already retries this status for you. The message means that the token, which a refusal issues for a retry on another model, can't be checked right now. It arrives as a 529 `overloaded_error`, unlike the other token errors, which are 400 `invalid_request_error` responses.

If you call the API without the SDK, resend the identical request with the identical token. Do it inside the token's 5 minutes, because after that the token has expired and the retry has to go without it.